**How do I shut off Microsoft 365 for just one chat without disconnecting my account?**

Use the per-conversation toggle. In the Claude conversation you want to change, click the "+" button in the lower left corner of the chat window, hover over "Connectors," find Microsoft 365 in the list, and toggle it off. The same steps turn it back on.

This control enables or disables the Microsoft 365 connector in that specific conversation, so there's no need to disconnect your Microsoft account. If you'd prefer to switch off only certain capabilities, such as email access while keeping document search, click "Microsoft 365" and toggle individual tools under Tool permissions.